**Q: Say I find a villa through the iQuota Hotels plugin for Claude and book it. I'm guessing my money goes to the villa itself and not to iQuota?**

Your guess is correct. According to the iQuota Hotels listing in the Claude marketplace, the traveller pays the property. The plugin, which is made by iQuota, lets you search live availability and make the booking directly with the place where you'll stay. It covers independent hotels, apartments and villas, and the searching and booking run through the iQuota MCP server.